**`roles/claude.admin` in CMEK setup**

`roles/claude.admin` is the IAM role needed to set up customer-managed encryption keys (CMEK) with Google Cloud KMS on Claude Models on Google Cloud (Anthropic managed). It stands in for Organization Admin, the role required on Claude Platform. On this product the Claude Console is opened from Google Cloud, and both the Claude Platform prerequisites and those naming no product still apply. Claude Enterprise has its own rule: the person must be an Owner or Primary Owner.